# How to log the shell commands that Claude Code skills run while loading

Injected commands are shell commands that execute as a skill or command loads in Claude Code. The `PreSkillShellCommand` hook event, which requires v2.1.332 or later, lets you record them.

**1. Write the script.** A command hook reads its JSON input from stdin. Save this as `.claude/hooks/log-injected.sh`:

```bash
#!/bin/bash
jq -c '{skill: .command_name, source: .command_source, by: .invoked_by, cmd: .tool_input.command}' >> /tmp/injected.log
exit 0
```

**2. Register it** in `.claude/settings.json` (macOS and Linux):

```json
{
  "hooks": {
    "PreSkillShellCommand": [
      {
        "matcher": "Bash|PowerShell",
        "hooks": [
          { "type": "command", "command": "${CLAUDE_PROJECT_DIR}/.claude/hooks/log-injected.sh", "args": [] }
        ]
      }
    ]
  }
}
```

**3. Read the log.** The `skill` value names what was loading, for example `pr-summary`, and a plugin's skill looks like `my-plugin:deploy`. The `source` value gives its origin, such as `userSettings`, `projectSettings`, `policySettings`, `plugin`, or `builtin`. The `by` value comes from `invoked_by`:

* `"user"`: you typed the skill's name, or an Agent SDK app sent it
* `"claude"`: Claude invoked the skill, or a session-scoped scheduled task did
* `"other"`: any remaining case, such as a subagent preloading the skill

**4. Know what the log covers.** Commands rejected by the permission check on injected commands never appear, since the hook is called after that check. Sessions in `bypassPermissions` mode are logged too, because the hook runs in that mode.

**5. Choose the event name if you add JSON responses later.** Responses follow the `PreToolUse` format. When the script serves only this event, `hookEventName` can be `PreSkillShellCommand`. When the same script also handles `PreToolUse`, keep `hookEventName` set to `PreToolUse`.